A genealogist, Siobhán, is hunting through Google Drive for files about the O'Brien family or the Walsh family, leaving out anything in the trash. The apostrophe in the surname keeps breaking her search.

The Google Drive API v3 has a search query language, used in the `q` param of `files.list` (the `GET /files` call). The google-drive-api skill's reference in anthropics/claude-tag-plugins gives its rules. Terms are combined with `and` or `or`, negated with `not` and grouped with parentheses. String literals use single quotes, so an apostrophe inside one has to be escaped: both `'` and `\` are escaped with `\`. Siobhán's query becomes:

```
(name contains 'O\'Brien' or name contains 'Walsh') and trashed = false
```

The parentheses keep the two surnames together as alternatives, and the trash condition then applies to both.